"A human decides" is the meaning that the ⚠️ flag carries when an entry in a privilege log is too close to call. The aim is for the attorney's time to go entirely to the entries that need thought, once the obvious ones are sorted. This rule belongs to the privilege-log-review skill, invoked as `/privilege-log-review`, in the litigation-legal plugin of Anthropic's claude-for-legal repository on GitHub. Making close privilege calls appears on that skill's list of things Claude is instructed not to do.